Soo-jin works in a publisher's production department and has a long list of titles that all need the same update in an outside system. She wants her Claude Code plugin to work through the list and tell her at the end which updates went through.

The batch operations pattern in the plugin-dev toolkit's tool-usage reference, which belongs to the mcp-integration skill, is built for multiple calls to the same MCP (Model Context Protocol) tool:

```markdown
Steps:
1. Get list of items to process
2. For each item:
   - Call mcp__plugin_api_server__update_item
   - Track success/failure
3. Report results summary
```

The list is obtained first. The one tool, here the example `mcp__plugin_api_server__update_item`, is then called once per item, and each outcome is recorded as a success or a failure. That tracking supplies the summary in the final step, which is the report Soo-jin asked for.